**List Federation Rule Workspaces (Claude API)**

List Federation Rule Workspaces is the Claude API endpoint that lists the workspaces of one workload identity federation rule. It uses the `GET` method, and its path names the rule through `federation_rule_id`:

```http
GET /v1/organizations/federation_rules/{federation_rule_id}/workspaces
```

Authentication requires an OAuth access token with the `org:admin` scope. The endpoint does not accept Admin API keys.